If running `/diff` in Claude Code brings up the earlier panel and diff viewer, check whether a built-in mod has been turned off in `/plugin`. The diff panel that sits beside the conversation and the diff dialog that opens above the prompt share one origin, and disabling it sends `/diff` back to the older views. The mod that provides both of them is named `cc-plugin-diff`.